**`preferredDisplayMode` on the `ui://` resource**

`preferredDisplayMode`, set to `fullscreen` on the server, asks Claude to open an MCP App view (a rendered instance of the app's UI) in the side panel without a click. The field belongs in `_meta.ui` of the view's `ui://` resource, on the content item in the `resources/read` result. With the MCP Apps SDK, the read callback passed to `registerAppResource()` returns this item in `contents`. The field is an extension outside the MCP Apps specification, and its location can change.

```json
{
  "uri": "ui://example/home",
  "mimeType": "text/html;profile=mcp-app",
  "text": "<!DOCTYPE html>...",
  "_meta": { "ui": { "preferredDisplayMode": "fullscreen" } }
}
```